**`prefix_mismatch_behavior` set to `"error"` without compaction**

With `prefix_mismatch_behavior` set to `"error"` on the Claude Messages API, three edits to a conversation with no compaction each got a 400 error in Anthropic's November 2026 test: adding a tool to `tools`, rewording the system prompt, and removing a text block from an earlier user turn. The test ran on Claude Opus 5.5 and Claude Fable 5.2 with adaptive thinking, `high` effort, no caching, one tool defined, and `tool_choice` set to `none`.